**What Git instructions belong in my prompt?** I'm writing a prompt template for self-hosted Claude Managed Agents sessions that have a repository attached.

Include two. First, name the branch to push to. The agent isn't told up front which branches your settings allow, since the server names them only after it has refused a push. Second, tell the agent to fetch newer commits, because the server doesn't refresh a session's clone. For a server that allows `refs/heads/agent/` in `git.allowed_push_refs`, the wording could be:

```
Fetch the newest commits before you start. Push your changes to agent/fix-tests.
```

The branch you name has to be one that `git.allowed_push_refs` covers.